In the employment-legal plugin from Anthropic's claude-for-legal repository, the cold-start interview's question about who will use the plugin day to day determines the work-product header, the label placed on each document the plugin drafts. It applies to every termination memo, handbook draft and investigation summary. When the user is a lawyer, outputs receive the privilege header. When the user is a non-lawyer, outputs receive the "research notes, review with counsel" header.